**Granting a spend limit increase from Go**

Saying yes to a request for a higher organization spend limit means a POST to /v1/organizations/spend_limit_increase_requests/{spend_limit_increase_request_id}/approve. With the Anthropic Go SDK, the reply is a `*anthropic.BetaOrganizationSpendLimitIncreaseRequestApproveResponse` and an `error`, not the `*anthropic.BetaSpendLimitIncreaseRequest` that a denial gives back. Supply the request's ID and an `anthropic.BetaOrganizationSpendLimitIncreaseRequestApproveParams` body to the beta method `client.Beta.Organization.SpendLimits.IncreaseRequests.Approve`.

```go
// body is an anthropic.BetaOrganizationSpendLimitIncreaseRequestApproveParams
approved, err := client.Beta.Organization.SpendLimits.IncreaseRequests.Approve(ctx, requestID, body)
if err != nil {
	return err
}
```